Priya maintains a Claude Code plugin for her agency's web team. Its safety checks are shell scripts full of hard-coded patterns, and she wants an ordered plan for replacing them with checks written in plain language.

The migration guide in the hook-development skill of the plugin-dev toolkit (anthropics/claude-plugins-official) gives that plan. It covers moving from a command hook, which runs a script, to a prompt-based hook, in which an LLM reasons over written criteria. Its checklist has seven steps:

1. Identify the validation logic in the command hook.
2. Convert hard-coded patterns to natural language criteria.
3. Test with edge cases the old hook missed.
4. Verify the LLM understands the intent.
5. Set an appropriate timeout, usually 15-30 seconds for prompt hooks.
6. Document the new hook in the README.
7. Remove or archive old script files.